To rehearse releases safely, a freight-quote assistant's team registers a second, test-only copy of its app in the Claude Console. To save time, they plan to reuse the machine account that already charges shippers in production.

Linked billing (beta on the Claude API) lets customers pay for Claude usage through their own Claude organization, and each OAuth app that uses it needs an operator service account of its own. The operator is the non-human account that bills the app's linked customers, and it must not be the operator of another app. A test app counts as another app.

With the Admin role, the team does this:

1. Create a new service account and its federation rule.
2. Open the test app's **Client authentication** tab.
3. Under **Operator service account**, select the new account.
4. Click **Save**.